Engineers are going three to five times faster, according to a CEO quoted on Anthropic's Problem Solvers page, who called Anthropic's models "pretty clearly ahead of the curve." His company's partnership with Anthropic deepened after a new Claude model (version not stated), provided in early access, held up against the company's toughest benchmark. The CEO who ran that test was Scott Wu of Cognition.